Pages are loading slowly at a travel-booking site, a nightly job has failed, and customers say the support chatbot is giving weak answers. The engineer on call needs evidence of what went wrong, and her manager dislikes paying to keep detailed logs.

ClickHouse Cloud, a fully managed analytical database, addresses this under Observability in its Claude Marketplace listing. The listing says the service helps find the cause of slow requests, failed workflows and poor AI responses, which are her three problems. It says it gives developers, SREs (site reliability engineers) and their agents the evidence to resolve incidents and improve application behavior. On the manager's concern, the listing says ClickHouse Cloud keeps full-fidelity telemetry, the complete recorded data about how a system runs, "affordable to retain and fast to query."